A Google Cloud project that gets linked to a company after the company accepts Anthropic's Platform Zero Data Retention terms can still end up covered, whether the company or Anthropic made the link. The coverage might extend to models outside those terms, and setting data retention on the project in Google Cloud might not block it. The company has no way to reverse it, and the Anthropic account team might have none. This is how zero data retention (ZDR) can spread across linked projects on Claude Models on Google Cloud (Google managed).